An inventory agent asks `claude-opus-5-6`, "Will product MUG-7 sell out before a reorder lands?" and the output ends at a request to look up MUG-7, with no answer. This is the expected result of sending a single Claude Messages API request when Claude needs a tool: the response finishes on the call. What the program lacks is a tool loop, code that executes each requested call and sends its result back so Claude can continue.